**Q: I'm reading through the Small Business plugin's skills. It looks like brand colors are worked out once at onboarding and later skills just read the stored result. Is that how it's designed?**

That is the design. The smb-onboard skill in Anthropic's Small Business plugin tells Claude to save the resolved brand values, not the raw scrape of the website, in the Brand colors and Logo fields of the `## Business context` block. The format for that block is given in onboard-checklist.md. The stated purpose is that every later skill's artifact reads the same finished tokens, meaning the final style values, without re-deriving them.